**Q: If I put a budget on a Claude Managed Agents deployment, is that one shared pot for all the sessions it kicks off?**

No, it is applied per session. Since August 7, 2026, deployments have accepted the same budget that sessions accept, and a deployment applies that budget to each session it starts. The amount is in cents and spend is priced at public list rates, so a budget of "500" gives every session a hard cap of $5. Ten sessions started by that deployment each get their own $5 cap.

A session that reaches its cap pauses with the `budget_reached` stop reason instead of starting new model requests, and changing or removing the budget resumes it.